**Q: `method_type` on the two-step verification events: safe to model as a closed enum?**

A: No, leave room for unknown values. In the Claude Compliance API activity feed (`GET /v1/compliance/activities`), the `two_step_verification_method_added` and `two_step_verification_method_removed` activities describe the kind of method in `method_type`. Its values are `"sms"`, meaning codes sent by text message, and `"unspecified"`, but more values may be added over time. A parser that rejects anything outside those two strings could fail on a later event, so add a fallback branch, as in this Python example:

```python
labels = {"sms": "Text message codes", "unspecified": "Unspecified"}
method_type = activity["method_type"]
label = labels.get(method_type, method_type)
```